Signing with AWS credentials instead of sending a key takes one option on the v1 TypeScript AWS and Bedrock clients for Claude. Setting the key option to `null` now clears the key:

```typescript
const client = new AnthropicBedrock({ apiKey: null });
```

When a key is in use, its location differs from v0. Code that read it from `client.authToken` on `AnthropicBedrock` should read `client.apiKey` in v1.